# Design note: who controls program versions on SSH hosts

This note covers Claude Desktop on third-party (3P) installed from the offline installer, with SSH remote sessions to Linux hosts. Each host receives two programs from Claude Desktop, the remote server and the Claude Code engine. The question is what makes those programs change.

**The app version sets both program versions.** The remote server and the engine on a host follow the Claude Desktop version. To know which builds a session uses, look at the Claude Desktop version on the connecting device.

**The copies come from the installed package.** For Linux hosts, Claude Desktop picks up the copies bundled in the offline package automatically. Selecting them takes no setting, so there's nothing to add to a managed configuration for this purpose.

**`disableAutoUpdates` ties changes to your release process.** With `disableAutoUpdates` set, a new installer that you distribute is the only thing that changes the two programs on your hosts. An air-gapped deployment sets it to `true`, since the app can't reach the update feed from such a network.

**The engine doesn't update itself.** Claude Desktop launches the engine with `DISABLE_AUTOUPDATER` set to `1`, and that value switches off the engine's background updates.

The two names are easy to confuse:

| Name | Who sets it | Effect |
| - | - | - |
| `disableAutoUpdates` | The administrator | Turns off Claude Desktop's automatic updates, so host programs change only with a new installer |
| `DISABLE_AUTOUPDATER` | Claude Desktop, when starting the engine | Stops the engine's background updates |